`storage_already_registered` is an Admin API error code, found in `error.details.error_code`, for customer-owned storage in Enterprise Frontier Safeguards (beta). It means that your organization registered this bucket earlier, so an External Storage, Anthropic's record of the bucket, already exists for it. Look the record up with the request below and carry on with its `id`.

```
GET /v1/organizations/external_storage
```